**When `ant` requests reach the Claude API instead of Google Cloud**

Command-line requests meant for Claude Models on Google Cloud (Anthropic managed) can end up at the Claude API if the tool is too old. An `ant` CLI earlier than 1.39.0 pays no attention to settings like `ANTHROPIC_GOOGLE_CLOUD_PROJECT` and `ANTHROPIC_GOOGLE_CLOUD_WORKSPACE_ID`. Upgrading addresses this cause: the platform calls for the latest `ant`, meaning version 1.43.0 or newer.